A smart-greenhouse company packages instructions for cleaning its sensor exports and labels the package "Processes data". A reviewer asks two questions: which data, and under what circumstances?

Those are the two things an Agent Skill's `description` field should answer. This field in the `SKILL.md` frontmatter makes Skill discovery possible, so it should state what the Skill does and when to use it, with specific triggers or contexts and the key terms involved. `Processes data` is one of Anthropic's examples of a vague description to avoid, along with `Helps with documents` and `Does stuff with files`. None of the three names a trigger.

A rewrite for the greenhouse covers both halves:

```yaml
description: Cleans greenhouse sensor exports and summarizes temperature and humidity trends. Use when the user mentions sensor logs, climate readings, or gaps in an export.
```

The field allows up to 1,024 characters.